Customers of a hosted chatbot builder switch their bots' instructions partway through a chat. The builder's backend was written to expect one prompt at the top, so it lifts any later instruction into the Claude API's top-level `system` field. One customer's bike-shop bot sends this after a user message:

```json
{
  "role": "system",
  "content": "The spring sale has ended. Quote regular prices."
}
```

This is a mid-conversation system message, available on models that accept system messages, and its position is deliberate. On Claude models with preserved thinking, such as Claude Opus 5.6, relocating it into `system` makes the thinking already in the conversation invalid. The request fails the prefix check and can get a 400 error.

The backend should forward the message at the position where the customer placed it and keep the top-level system prompt the same on every request.